**Design review: webhook delivery for an MCP events server**

A team proposed the following behavior for a server implementing webhook mode of SEP-3415 (MCP Events Extension, created 2026-10-05, Final). The comments measure it against the design as accepted.

> Validate the callback host once, when the client subscribes, and follow redirects on delivery.

This leaves the server open to SSRF and DNS rebinding, where it is coerced into requesting internal hosts. Validate the IP at delivery time against the IANA special-purpose registries, connect to that validated IP with the original Host and SNI, and follow no redirects. A callback-URL allowlist is an optional extra.

> Start POSTing as soon as `events/subscribe` succeeds.

Endpoint verification is mandatory before delivery is activated, because otherwise an attacker can aim traffic at a victim's URL. Cache the result per `(principal, url)`, and rate-limit both subscribes and each destination.

> Copy the endpoint's response body into `deliveryStatus.lastError` to help debugging.

That creates a response oracle for probing internal services. The field holds a fixed category string only, with no raw bodies, headers or status lines.

> Allow anonymous webhook subscriptions, and let anyone holding the `id` unsubscribe.

Webhook mode requires an authenticated principal, and subscription identity includes `principal`. The derived `id` is a routing handle and not a capability. Without these rules one tenant could unsubscribe another or rotate its secret.

> Grant no-expiry TTLs with no cap on subscriptions.

A no-expiry grant is allowed, but the server then explicitly accepts the retention burden. Enforce limits with `ResourceExhausted`. With a finite TTL, subscriptions that are not refreshed expire.